**Q: We want our Zoom app to create a whiteboard from an import and then see how the import is going. Which permissions are those?**

Those are two separate classic OAuth scopes, one for each action, as listed in the reference bundled with the partner-built Zoom plugin for Claude (anthropics/knowledge-work-plugins repository).

Creating the whiteboard uses the Create a new whiteboard by import API. It is associated with `whiteboard_import:write`, which concerns the user's whiteboard import information, and with `whiteboard_import:write:admin`, which concerns the account's.

Checking progress uses the Get whiteboard import status API. That one is associated with `whiteboard_import:read` for the user's import information and `whiteboard_import:read:admin` for the account's. Each of these four scopes has a single API listed.